Searching `MessageCreateParams.Builder` for an effort setter turns up nothing, because the Claude API Java SDK nests effort inside a separate object. The steps are to build that object with the wanted level and then pass the result to the request builder. The object's class is `OutputConfig`, in package `com.anthropic.models.messages`, and the receiving method is `.outputConfig(...)`.

```java
MessageCreateParams params = MessageCreateParams.builder()
    .model("claude-opus-5-6")
    .maxTokens(16000L)
    .outputConfig(OutputConfig.builder().effort(OutputConfig.Effort.HIGH).build())
    .addUserMessage("What is 27 * 453?")
    .build();
```